**Migration procedure: adding refresh tokens after customers have linked**

Use this when an OAuth app with Linked billing (Claude Platform, beta) launched without refresh tokens and now needs them. Linked billing lets customers pay for your product's Claude usage through their own Claude organization.

**Why the migration is needed.** Each customer connection supplies an access token that bills that customer alone and expires within 1 hour. Only a refresh token lets you get replacements without going back to the customer. Had **Offline access** been on before anyone linked, no second approval would be required.

**Steps**

1. In the Claude Console, with the Admin role, open the app's **Permissions** tab and turn on **Offline access**. The app may now request the `offline_access` scope.
2. Wait a few minutes. Saved changes take time to reach `auth.claude.com`, Anthropic's authorization server, and a pushed authorization request sent before the scope change arrives is refused with `invalid_scope`. If that happens, wait and resend.
3. Send every linked customer through approval again, using their existing user profile and asking for both scopes:

   ```
   billing:attribution offline_access
   ```

4. Leave existing links in place. Customers are not unlinked before approving again.
5. Store the new connection ID returned by the code exchange in place of the old one.
6. Ask new customers for the same two scopes when they first approve.

**While you are on the Permissions tab.** You may see the deprecated scope `org:billing_attribution` listed. This procedure does not involve it, and removing it is permanent.